Renaming is the fix when Claude Sonnet 5.6 rejects an MCP connector server name. Change the name in `mcp_servers` and in `tools`. If the conversation is already under way, change `server_name` in each `mcp_tool_use` block that you send back too. Doing so edits earlier turns, so the rest of that conversation needs the `thinking-binding-controls-2026-08-01` beta header and `"drop_block"`, a stopgap that can raise output tokens:

```json
{
  "model": "claude-sonnet-5-6",
  "max_tokens": 16000,
  "thinking": {
    "type": "adaptive",
    "block_binding": { "prefix_mismatch_behavior": "drop_block" }
  },
  "messages": [{ "role": "user", "content": "..." }]
}
```